Identity and credentials in self-hosted Claude Managed Agents come in three mechanisms:

- **Agent identity:** the server signs a short-lived token that names the agent, which lets an MCP server or gateway grant access per agent.
- **Secret manager:** the server keeps vault credentials in AWS Secrets Manager, Google Cloud Secret Manager, HashiCorp Vault, or Azure Key Vault.
- **Environment variable credentials:** the agent's commands call a service while the sandbox holds only a placeholder, and the egress gateway puts the real value into the agent's requests.